**Finding what a group's Claude Code settings looked like before**

To read or bring back older settings for a group of Claude Code users on an Enterprise plan, an admin looks through saved versions by save time and author. If the author no longer belongs to the organization, the entry reads **Unknown organization member**. The same steps work for the catch-all configuration, which serves members who match no group configuration. In claude.ai, go to **Organization settings > Claude Code > Managed settings**, open the configuration, and switch to its **Advanced** tab. The control next to `settings.json` on that tab is the version menu, where you choose a version and read its settings.